**Runbook: a Claude Fable 5.1 session has grown very long**

Use this runbook when an agent on the Claude API has built up a large history and someone proposes cutting it.

**Step 1. Ask whether it needs cutting yet.** Tokens that Claude Fable 5.1 reads from the prompt cache cost $0.25 USD per million, which is 2.5 percent of its input price. Other models have other cache read prices. At this rate, compacting (condensing the conversation) early for savings can be the wrong trade between cost and intelligence, so experiment with a later trigger.

**Step 2. Rule out the in-place summary.** Replacing older turns with a summary while later turns stay fails the prefix check, the API test that passes a replayed thinking block only when everything ahead of it is unchanged. It also invalidates the prompt cache from the edit onward. Reminders that are inserted and later deleted, and mid-session system prompt changes, have the same two effects.

**Step 3. Let the server trim.** Server-side compaction or context editing can do the shortening.

**Step 4. If the client has to compact, one option is to restart clean.** Send a single summary message and the new user turn, and drop everything else. Nothing can fail the check because no thinking blocks remain, and Claude Fable 5.1 thinks afresh on the compacted conversation.

**Step 5. Make other changes by appending.** New instructions or tools go in a mid-conversation system message, with `system` and `tools` left alone. Per-turn reminders go in turn-scoped system messages, which are `role: "system"` entries carrying `clear_at: "next_user_message"`. Those are in beta and need the header `mid-conversation-system-clear-at-2026-08-21`.